**Q: I've reviewed plenty of protocols, and I believe Anthropic's clinical-trial-protocol skill stress-tests its sample size by shifting the assumptions 20%. Is that correct?**

Correct. The sensitivity analyses in protocol Section 9.2, as the skill in anthropics/life-sciences directs, have Claude recalculate N per arm under three alternative scenarios. One lowers the effect size by 20% (X * 0.8, or P2-P1 reduced by 20%). Another raises it by 20% (X * 1.2). The third increases the standard deviation by 20% (Y * 1.2). Each scenario gets an interpretation of what happens to power. The template concludes that the proposed sample size is robust to moderate deviations from assumptions, and it warns that the study may be underpowered or overpowered if the actual effect size or variance differs substantially from them.